**Q: I'm new to this. What does Claude read to come up with new test inputs in modernize-verify, and does it matter whether I rewrote the code or just upgraded it?**

It does matter. The Code Modernization plugin's `modernize-verify` command has Claude invent fresh inputs, ones development never used, and the reading list depends on the kind of move.

For a rewrite, Claude reads `cases.json`, `BUSINESS_RULES.md` and the deliberate deviations recorded in the notes. An input that hits a deliberate deviation produces a difference for a person to approve, not a defect.

For an uplift, a move that stays on the same stack, no rules or cases exist, so Claude reads `DELTA_CATALOG.md` instead. When the uplifted code is a library, one input means one call with one argument set, saved as one output per call or per site.